A member might send one Claude artifact to the same partner application twice, creating a temporary link to the exported file each time. Anthropic's Compliance API feed (`GET /v1/compliance/activities`) keeps those two events apart, because every link that is created gets a fresh tagged ID for its send. That identifier is found on the `claude_artifact_sent_to_partner` activity, in the field `claude_artifact_send_id`.